**Do I need my own retry logic for the fallback credit 400 if I use the Claude Agent SDK?**

We run the Claude Agent SDK, and sometimes Claude Code, inside a Claude Managed Agents cloud sandbox set to `limited` networking. I was about to write a handler for the rejected credit.

**Answer:** Those two tools already cover it. In Managed Agents (beta), a Messages API request that redeems a fallback credit from a `limited` sandbox gets a 400 whose message includes `cannot be redeemed from a sandbox with restricted network access; retry without it`. Both Claude Code and the Claude Agent SDK respond by retrying without the credit on your behalf. For code that calls the Messages API directly, move the call out of the sandbox or retry it without the credit yourself.